A mock server, set up from the OpenAPI spec, is what the test suite for the `ant` Claude Platform CLI runs against. Contributors to anthropics/anthropic-cli usually do not have to handle this server themselves, because most of the time the script that runs the tests manages it. That script is `./scripts/test`:

```sh
$ ./scripts/test
```